**Paxton Legal Research: Scope and Tools**

Paxton Legal Research is a listing from Paxton in the Claude marketplace. It brings research on U.S. law into Claude, and its tagline reads: "Research U.S. law in Claude—with citations you can open and verify." The stated purpose is to turn a legal research question into authorities that the user can inspect. An authority, in legal research, is a source of law such as a statute or a court decision that is cited in support of a point.

Through Paxton, Claude can search several kinds of U.S. legal material: statutes, regulations, rules and case law. The coverage also reaches two sets of administrative decisions, namely indexed decisions of the EEOC (Equal Employment Opportunity Commission) and the NLRB (National Labor Relations Board). The word "indexed" is part of Paxton's description, so the agency material that can be searched is the set of EEOC and NLRB decisions that has been indexed.

The connector, meaning the link between Claude and Paxton, supplies five tools. A tool is a named operation that Claude can call during a conversation. The five are:

- `get_citator_info`
- `get_source_text`
- `search_administrative_decisions`
- `search_case_law`
- `search_legal_research`

Three of the names begin with `search_` and two begin with `get_`. The citations that come out of research with Paxton Legal Research are meant to be opened and checked by the person asking the question.